Property ordering in structured outputs on Claude 5.5 and earlier models (including Claude Mythos Preview) follows the schema: Claude writes properties in the listed order, required or optional. It can skip an optional one, and after writing a later property it can't go back.

```json
{
  "type": "object",
  "properties": {
    "notes": { "type": "string" },
    "name": { "type": "string" },
    "email": { "type": "string" },
    "age": { "type": "integer" }
  },
  "required": ["name", "email"],
  "additionalProperties": false
}
```

Here the optional `notes` precedes the required `name` and `email`. If Claude begins with `name`, the output can't contain `notes`, even when the input supplies a value. The request succeeds anyway.